In the Claude for Manufacturing plugin, a live dashboard can be published successfully while the write of its record to the artifact's database fails. The page is then updated but its history is not. The plugin's rules have the skill report that split directly, in words such as: *"Updated the dashboard; the record for 2026-08-31 was not stored, so the trend will show a gap for that day until this day is re-run."*